Hikers ask a trail guide app about route conditions, and the answers depend on ranger notes held by a server that the app connects to itself. Sometimes the Go backend should place a note directly in the message to Claude. At other times it should upload the note as a file.

The notes are Model Context Protocol (MCP) resources, and the Anthropic SDK's client-side MCP helpers convert a resource either way: to a Claude API content block, or to a file object for upload. In Go the calls are `mcp.ResourceToBlock(resource)` and `mcp.ResourceToFile(resource)`. Names vary across SDKs, and each helper takes the resource:

| Language | Content block | File object |
| --- | --- | --- |
| TypeScript | `mcpResourceToContent` | `mcpResourceToFile` |
| C# | `BetaMcp.ResourceToContent` | `BetaMcp.ResourceToFile` |
| Go | `mcp.ResourceToBlock` | `mcp.ResourceToFile` |
| Java | `BetaMcp.mcpResourceContents` | `BetaMcp.mcpResourceFiles` |
| PHP | `BetaMcp::resourceToContent` | `BetaMcp::resourceToFile` |
| Ruby | `Anthropic::Mcp.resource_to_contents` | `Anthropic::Mcp.resource_to_files` |